**Worked example: moving a Claude Desktop on 3P setup to the Enterprise Admin Console**

An administrator has managed Claude Desktop on a third-party (3P) deployment through an MDM profile and now wants the Enterprise Admin Console to manage it. The console keeps a hosted configuration that each app downloads. The administrator sorts the existing keys into groups.

First come keys with an Admin Console badge and no hover text. These fit the hosted configuration. Those that have a field on a console page are entered there, and the rest go in by importing a configuration file or through the Admin API.

Next, the administrator checks values. `inferenceProvider` and `inferenceCustomHeaders` both carry the badge, yet the hosted configuration would refuse the Claude API as the inference provider, and it would refuse an API key or token inside a request header.

Keys marked "Set automatically" are skipped. Each time an app downloads the configuration, Anthropic fills them from the organization's own settings, for instance its name or built-in browser settings, and a value written for them has no effect.

The bootstrap keys `bootstrapHeaders`, `bootstrapHeadersHelper` and `trustBootstrapDelivery` cannot move. Their entries say "Not available", which means the hosted configuration can't hold them. They are MDM only: settable in an MDM profile or the local configuration file, and ignored in a bootstrap server's response.

Last are the proxy settings. `egressProxyUrl` and `egressProxyPacUrl` have no badge, so the console can't set them. The administrator keeps the MDM profile on the devices, because the app still reads a few keys from it under console management, including the network proxy keys.